Deciding where a Pinecone index runs means choosing a cloud provider and a region. The Claude Cookbook's February 2024 Python notebook on retrieval-augmented generation with Claude and Pinecone deploys on `aws` in `us-west-2`, and it records that choice in a `ServerlessSpec` object stored as `spec`. Talking to Pinecone at all requires a client first, built by passing the Pinecone API key to the `Pinecone` class:

```python
from pinecone import Pinecone
from pinecone import ServerlessSpec

pc = Pinecone(api_key=PINECONE_API_KEY)
spec = ServerlessSpec(cloud="aws", region="us-west-2")
```